After creating an agent or an environment for Claude Managed Agents (beta), a Rust program needs one value from each response: the identifier to save for later. Creation is asynchronous, so the program awaits the call, propagates errors with `?`, and reads `.id` from the result. The same shape serves `client.beta().agents()` and `client.beta().environments()`. This example passes an `AgentCreateParams` value as `params`:

```rust
let agent_id = client.beta().agents().create(params).await?.id;
```